Claude 5-series support in the Claude Managed Agents session event stream (beta) covers thirteen models:

- Fable: `claude-fable-5`, `claude-fable-5-1`, `claude-fable-5-2`
- Mythos: `claude-mythos-5`, `claude-mythos-5-1`, `claude-mythos-5-2`
- Opus: `claude-opus-5`, `claude-opus-5-5`, `claude-opus-5-6`
- Sonnet: `claude-sonnet-5`, `claude-sonnet-5-5`, `claude-sonnet-5-6`
- Haiku: `claude-haiku-5-5`

An agent on any of them can have its session followed and steered through events. The feature supports `claude-mythos-preview` as well.